**I assumed disabling OpenTelemetry in Anthropic's google-cloud-sdk package means editing the client code. Is that the only route?**

No, a code change isn't required. The OpenTelemetry tracing that came with version 0.1.0 (2026-10-14) of the google-cloud-sdk package in Anthropic's TypeScript SDK can also be disabled with a setting:

```
ANTHROPIC_OPEN_TELEMETRY=false
```

This is an alternative to passing `openTelemetry: false` to the client, and either one turns the feature off. What gets disabled is the behavior that release added: spans created with your app's global tracer provider (when one is registered) and exported with your other traces, plus trace context headers that the global propagator adds to requests.